An account manager already asks Claude at claude.ai to look up Gmail threads and calendar meetings before client calls. Now she has a renewal deck open in Google Slides and wants Claude to change the slides themselves. She wonders whether her existing setup does that.

She is dealing with two separate things. What she uses today are the Google Workspace connectors in Claude, which let Claude search and reference her Drive, Gmail, and Calendar while she chats at claude.ai.

Editing the deck calls for Claude for Google Workspace, an extension that works in the opposite direction: Claude comes to the Docs, Sheets, or Slides file she is already in, as a sidebar that reads and edits it. It is in beta for Pro, Max, Ultra, Team, and Enterprise plans. She installs it from the Google Workspace Marketplace, which her Google account must be allowed to use for installs.